Lucía has her own feature half finished when a colleague asks her to check a different piece of work. She wants Claude to look at that work and leave her current branch out of it.

In Claude Code, `/code-review` reviews the current branch when typed alone, but it also accepts a target. A target can be a pull request number, a branch name, a file path, or a Git revision range, and Claude receives the text as the thing to review. The order is fixed: the target comes after the effort level and any flags.

```text
/code-review high --comment 1234
```

Here `high` is the effort level, `--comment` posts the findings, and `1234` is the pull request number. One exception applies: with `ultra`, Claude Code reads the target text differently.